A care coordinator at a health plan has information about one member spread across claims and care records, and she has to work out what should happen next. She would welcome help, as long as a person sees any advice before the member does.

UST CarePath is aimed at this kind of problem. It is the healthcare offering from UST, a global digital transformation company that embeds Claude into the systems it builds and runs for clients. According to the UST case study on claude.com, UST CarePath uses Claude to turn scattered claims and care data into clear next steps.

One condition is part of how it works: human approval comes before any member-facing recommendation. Claude produces the next steps from the data, and a person approves a recommendation before it goes to a member.